The host-side memory API of Claude Managed Agents, reached in the Python SDK as `client.beta.memory_stores.memories.*`, lets a developer's own code work on the memories in a memory store with no agent session involved. A memory store is a workspace-scoped collection of small text documents that persists across sessions. The API has three intended uses: review workflows, correcting bad memories, and seeding stores out-of-band. Memory stores are in public beta under the `agent-memory-2026-07-22` header, which the SDK sets automatically on these calls. Adding `managed-agents-2026-04-01` to the same request returns a 400.